"This session needs your organization's launcher" is a Claude Desktop card for SSH remote sessions. A launcher is what an organization has start Claude Code on the remote host, and the card means that one started this session or the session that it was made from. Continuing the session takes two conditions together: the host must still name the launcher, and the setting `claudeCodeProcessWrapperEnabled` must be on.